`openshell-policy/` is a Claude Managed Agents self-hosted sandbox demo in Anthropic's claude-quickstarts repository that builds on the `openshell/` demo through its policy hook. Each kind of agent gets a ceiling that a person signs, starts with the least access, and grows, promotes and shrinks its network rules, with NVIDIA OpenShell's prover deciding every change. The demo adds a kill switch, a ledger of every policy decision, and a record of the connections OpenShell allowed and denied.